A freelance translator, Benoît, receives documents as attachments, answers group threads and forwards finished work to agencies. He wants to check that an AI assistant with its own mailbox would have tools for each of those chores.

The Inkbox plugin in the Claude marketplace gives the assistant its own inbox, and its listing shows eleven email tools. Four are for outgoing mail:

```
inkbox_email_send
inkbox_email_reply
inkbox_email_reply_all
inkbox_email_forward
```

Five deal with existing messages and threads:

```
inkbox_email_get
inkbox_email_delete
inkbox_email_flags_update
inkbox_email_thread_get
inkbox_email_thread_delete
```

Two handle attachments:

```
inkbox_email_attachment_get
inkbox_email_attachment_upload
```

Benoît's attachments, group replies and forwards each have a matching tool. According to the Inkbox listing, the assistant acts only when he asks, and Inkbox neither watches the inbox in the background nor sends anything on its own.